**Q: Where's my TikTok budget leaking? Does the PaidSync plugin find that?**

That is the purpose of `tiktok-wasted-spend`, one of six skills in the TikTok Ads Skills by PaidSync.ai plugin from the Claude marketplace. It hunts for TikTok ad spend that is not paying back. Ad groups and ads that have run up cost without any conversions are one thing it flags. It also picks out cases where cost per result sits far above target, along with placements and audiences that only buy cheap views.